**We'd like to build the Claude Managed Agents sandbox images ourselves and still install with the Helm chart on Kubernetes. What's the procedure?**

Check out `anthropics/anthropic-cli` at the release's tag, `sandboxes-v<version>`. Build the dispatcher image and the sandbox image from that checkout and push both under the release's version, which is also the version of the `cma-sandboxes` chart. Replace `REGISTRY` with your own registry:

```sh
TAG=<version>   # the release's version, which is the chart's
docker buildx build -f sandboxes/dispatcher/Dockerfile -t "REGISTRY/cma-dispatcher:$TAG" --push sandboxes
docker buildx build -t "REGISTRY/cma-sandbox:$TAG" --push sandboxes/image
```

The two build contexts differ: `sandboxes` for the dispatcher and `sandboxes/image` for the sandbox. Then put your registry in the chart's `image.registry` setting. Since the chart already uses its own version as the tag, images pushed under that version need no `image.tag`.